A two-person design studio is changing hands, and the new owner's developer scripts the departure of the previous owner from the studio's Claude Console organization. The removal comes back with a 400, and the previous owner happens to be the only admin.

Admin API errors for sensitive actions put their code in `error.details.error_code`. Here it reads `cannot_remove_last_rbac_role`, which means the request would leave the organization with no admin.

The remedy is to reorder the steps. Someone else must become an admin first, and the departing admin can be removed afterward:

```
POST   /v1/organizations/users/{user_id}   # give the new owner the admin role
DELETE /v1/organizations/users/{user_id}   # then remove the previous owner
```

Both steps need a credential that can manage admins, such as an access token an admin gets by signing in with the `ant` CLI.